**Q: I keep seeing Palmate in the Claude marketplace. What does that plugin actually let me do from inside Claude?**

The Palmate plugin lets you work with Palmate from Claude. Its marketplace listing names three kinds of work. You can read your chatbot projects, conversations and statistics. You can run your WhatsApp templates and campaigns. You can also ask Palmate for changes, which you submit as change requests, meaning requests that Palmate change your bot or project. The plugin is made up of a connector named Palmate, a skill named palmate, and two commands, `/change-request` and `/request-status`.